Five questions separate one Zoom Team Chat or chatbot sample from another. Which OAuth flow type does it use, and how does it handle tokens? How does it verify webhook signatures? What support does it have for rendering message cards? Is its persistence model in-memory, file or database? Does local development rely on a tunnel, mock events or replay fixtures? These correspond to the "What to Compare" list in the Team Chat sample comparison of the partner-built Zoom plugin, in Anthropic's knowledge-work-plugins GitHub repository.